Declaring a small `record` right under the `using` lines feels natural, but it stops a top-level-statement `Program.cs` from compiling. The layout below, which defines the type before creating the Anthropic C# SDK client for the Claude API, will not build. A `class` or `struct` in that position fails the same way. Such definitions have to come at the end of the file, after the final top-level statement. The compiler reports the mistake as CS8803 (top-level statements must precede type declarations).

```csharp
using Anthropic;

record City(string Name);             // too early: causes CS8803

var client = new AnthropicClient();
```